**Document panel in the document-critique template**

The document panel is the left-hand area of the document-critique template in Anthropic's playground plugin (claude-plugins-official repository). It displays the full document under review with line numbers. Any line that has a suggestion gets a colored left border, and the color follows the suggestion's status: amber for pending, green for approved, and red with reduced opacity for rejected. Clicking a suggestion card scrolls the document to the relevant line.